**Files that a Claude Code watch relies on**

A watch, Claude's ongoing pull request work after `/ship` or `/steward`, ends when something changes a file that `gh`, `git`, or `/steward` relies on. Check files such as these:

- **Git's settings**: `git push -u`, `git branch -u`, and `git remote add` change them. An editor such as VS Code can add a setting to `.git/config` when it opens the repository or you switch back to it.
- **`.claude/settings.local.json`**: Claude Code writes it when you answer a permission prompt with "Yes, and don't ask again".

Review the change, then type the command from the `Stopped watching` line.